`resultsStream()` is the method on `$client->messages->batches` in the Claude API PHP SDK that delivers the results of a Message Batch, a set of message requests submitted together. Pass it the batch ID and iterate over the return value with `foreach`. Each `$entry` carries a `customID` naming the request it answers and a `result` describing the outcome.

```php
foreach ($client->messages->batches->resultsStream($batch->id) as $entry) {
    echo $entry->customID, ': ', $entry->result->type, "\n";
}
```